**The `peer` origin (TypeScript Agent SDK)**

`peer` is a `kind` of message `origin` in the TypeScript Agent SDK that identifies which agent sent a message. The sender is an in-process teammate or subagent, or a cross-session peer, meaning another of your Claude Code sessions. Cross-session peers require Claude Code v2.1.224 or later on macOS and Linux, while native Windows has its own requirement. Such a peer can run on the same machine, or on another of your machines when its message arrives through Remote Control.

```typescript
{
  kind: "peer";
  from: string;
  fromMode?: "bypass" | "prompting";
  name?: string;
  fromSession?: string;
  senderTaskId?: string;
  body?: string;
  verifiedPeerPid?: number;
}
```